**I'm new to serving Agent Skills over MCP. I understand that files become resources, but how are folders represented?**

Folders are resources too. SEP-2640, the MCP Skills Extension (Final, created 2026-04-23), calls them directory resources: MCP resources whose `mimeType` is `inode/directory`. That MIME type is what marks a URI as a folder instead of a file.

When a server exposes a skill namespace as individual files, each directory level counts as a directory resource. For a skill named `pdf-processing`, the root `skill://pdf-processing` is one, and so is every subdirectory, such as `skill://pdf-processing/templates`. On a server that declares `directoryRead: true`, these are the URIs you pass to `resources/directory/read` to see what a folder holds.